Picture an Azure subscription that passed verification in the Verification Portal for Claude Platform but wasn't linked, at a company whose customers don't use Claude through its product. The admin checks whether Claude is used in that subscription. Finding no deployed Claude model, the admin deploys one and repeats the link. Had a model been deployed already, the admin would have contacted the account team. That is the handling for “No Claude usage found in Microsoft Foundry for this subscription”.